Extracting high-quality, reliable information from expert content and data is the stated goal of one plugin in the Claude marketplace. Users pursue that goal by running queries against a collection called the Library, which its owner describes in its own words as "best-in-class" and "substantial". Both the collection and the Claude plugin that queries it carry the name Third Bridge.